# US-Only Inference in Claude Enterprise: An Overview

Each time Claude generates a response, a model processes the request on a server somewhere. That processing is called *inference*. Claude Enterprise has an organization setting, US-only inference, that determines whether this work stays within the United States.

The setting has two states. With it on, all of the organization's inference runs on servers located in the United States. With it off, inference may be routed to servers in other regions for speed and availability. Keeping inference in the United States comes with an increased cost for usage on Claude Opus 4.6, Claude Sonnet 4.6, and later models.

The US-only restriction reaches further than the visible replies in a chat window. It applies to usage across all the Claude apps, Claude Code and Claude Desktop among them. It also includes background processing, so the model work behind conversation titles and memory runs in the United States too.

As its name suggests, the setting governs inference and nothing else. It does not decide where the organization's data is stored, and it does not decide where connected third-party services process data.

Only one kind of plan offers the setting: a usage-based Enterprise plan. An organization on a Team plan will not see it, and neither will an organization on a legacy seat-based Enterprise plan. Being an Enterprise customer is therefore not sufficient by itself, because the plan must also be the usage-based kind.